The propose-before-building approach asks Claude Opus 4.8 for several visual directions first and an implementation second. It breaks the model's default cream-and-serif style, puts the choice in the user's hands, and yields meaningfully different directions from run to run. Use it if `temperature` was previously your source of design variety.

```text
Before building, propose 4 distinct visual directions tailored to this brief (each as: bg hex / accent hex / typeface — one-line rationale). Ask the user to pick one, then implement only that direction.
```